Every support ticket at Hana's company carries an exact creation time, but her director wants ticket counts by month and a view of which weekdays are busiest. The tickets live in Databricks.

Two kinds of function solve this, and the `sql-queries` skill in Anthropic's data plugin lists both for Databricks SQL. Truncating cuts a date back to a period, so all tickets from one month share a single value to group on. Extracting pulls out one part of the date.

```sql
-- Truncate to period
DATE_TRUNC('MONTH', created_at)
TRUNC(date_column, 'MM')

-- Extract parts
YEAR(created_at), MONTH(created_at)
DAYOFWEEK(created_at)
```

The two truncation forms order their arguments differently: `DATE_TRUNC` takes `'MONTH'` first and the column second, while `TRUNC` takes the column first and `'MM'` second. Hana groups on either one for monthly counts and on `DAYOFWEEK(created_at)` for the weekday view.